Before heading into an afternoon of meetings, Joon starts a remote task with `claude --cloud` on a repository stored on his employer's self-hosted GitHub. He is unsure where Claude's edits will end up and how he can check on the work while away from his terminal.

A Claude Code cloud session on a GitHub Enterprise Server (GHES) repository makes its own clone from GHES and pushes its changes back to a branch. Joon should look for the results on that branch on the GHES instance. To watch the session as it goes, he opens claude.ai/code, where progress can be monitored. All of this assumes that his organization is on a Team or Enterprise plan and that an Owner has connected the GHES instance to Claude Code.